# Workspaces on Claude Platform on AWS

Claude Platform on AWS is the Anthropic-operated Claude platform that you reach through an AWS account. Its inference and resource requests are each aimed at a workspace. The caller names that workspace in the `anthropic-workspace-id` header, using an ID made of the prefix `wrkspc_` and an alphanumeric identifier:

```text
anthropic-workspace-id: wrkspc_01AbCdEf23GhIj
```

## One workspace, one region

Each workspace is bound to a single AWS region, which is the region of the endpoint that was called to create it. A workspace created in `us-west-2` is reachable through the `us-west-2` endpoint and no other. Usage, quotas, cost, files, batches, and Skills roll up by workspace, so the Claude Console can show per-region breakdowns.

## The workspace as an IAM resource

Workspaces are also the primary IAM resource on Claude Platform on AWS. An AWS IAM policy grants or denies access to a specific workspace by its ARN, which follows this pattern:

```text
arn:aws:aws-external-anthropic:{region}:{account-id}:workspace/{workspace-id}
```

The resource segment carries the same `wrkspc_` ID as the request header. For the workspace above, in account `123456789012` and region `us-west-2`, the ARN is:

```text
arn:aws:aws-external-anthropic:us-west-2:123456789012:workspace/wrkspc_01AbCdEf23GhIj
```

## Creating, renaming, and archiving

Three surfaces manage the workspace lifecycle. The AWS Console has a **Workspaces** page, the Admin API has workspace endpoints, and the Claude Console has its own **Workspaces** page, where these operations need the Admin role. Any of the three can create an additional workspace, rename one, or archive one.